Two developers share an authentication listener for a Zoom desktop app. It compiles in one project and fails in the other, where the compiler says a notification callback overrides nothing (error C3668). The second project does not define `WIN32`.

The Zoom plugin's build-errors guide for the Zoom Windows SDK, kept in Anthropic's knowledge-work-plugins repository, says to match the SDK's conditional compilation. The SDK uses `#if defined(WIN32)` to include platform-specific methods, so an unguarded override fails when `WIN32` is not defined. The fix is to wrap the declaration in the same guard:

```cpp
// Wrong: will fail if WIN32 is not defined
void onNotificationServiceStatus(...) override;

// Correct: match the SDK's conditional compilation
#if defined(WIN32)
void onNotificationServiceStatus(...) override;
#endif
```

With the guard in place, the override is declared only in builds where `WIN32` is defined.